To get cost data on Claude Models on Google Cloud (Anthropic managed), an organization opens the Cost page in the Claude Console or calls the beta Usage and Cost Analytics API. The legacy cost report endpoint `/v1/organizations/cost_report` is not an option there. On that platform, the usage endpoint `/v1/organizations/usage_report/messages` is the only available endpoint of the legacy Usage and Cost API.